Omar is configuring a report generator on the Claude API and has to pick a cap on response length. His longest valid reports run about 3,000 tokens and most are far shorter. A colleague suggests capping near the average to save money.

The `max_tokens` parameter is a backstop, not a tuning knob. It is a hard ceiling on tokens generated in one response, and the model never sees it. A cap near the average would cut longer reports off mid-thought with `stop_reason="max_tokens"`.

He should set it to the largest legitimate response the task produces plus some headroom. For his workload, `max_tokens=4096` covers the 3,000-token reports and still catches the occasional runaway job. If everyday reports need to be shorter, he specifies the exact output shape in the prompt, ideally with an example.